When restoring a self-hosted Claude Managed Agents database on Docker Compose, you want the old server up without the rest of the stack. Pass only the server's service name to Compose: `docker compose up --build -d cma-server`. If your stack is built with `docker-compose.scale.yml`, the load balancer should come up alongside it, which takes one more service name, `lb`, at the end:

```bash
docker compose up --build -d cma-server lb
```

If the release being restored predates 0.16.0, substitute its earlier service and command names.